A systems administrator at a university research lab has been offered help lowering the lab's cloud bill. Before agreeing, she wants to know whether the outside company would take control of the lab's account or pool its purchases with other buyers.

For Archera, a platform that plans, buys and manages cloud commitments on AWS, Azure and Google Cloud, the company's listing in the Claude marketplace addresses this directly. It states: "Everything runs in your own cloud account — no account takeover, no bulk-buy, no arbitrage."

By Archera's account, then, the lab's commitments, such as Reserved Instances, Savings Plans or Committed Use Discounts, would be handled in the lab's own cloud account. This is Archera's own description of how it operates. If she proceeds, the Archera connector links Claude to that commitment portfolio through the listing's "Add to Claude" link.